Suppose a teammate publishes a new version of an Agent Skill using a Developer API key, and another removes an old Skill from the Claude Console. Both actions, like equivalent ones made through a CLI sign-in, can leave a record on Claude Platform, since creations and deletions of Skills and Skill versions are logged. The condition is timing: logging must already be active, because operations from a period when it was off are unrecorded and unrecoverable. The record is the Activity Feed, available while the organization's Compliance API is on.